"Identify the conduct" is Step 2 of send mode in the `cease-desist` skill, found in the ip-legal plugin of Anthropic's claude-for-legal repository. It asks the user to describe the infringement "in specifics, not adjectives" across five points. Who is doing it: entity name, individual or platform handle. What is accused: the mark, copy or product, with samples attached or described. Where: website URL, marketplace listing, physical retail or social media. Since when: the date first observed and the earliest use that can be documented. Evidence: screenshots, receipts, a watch-service hit or customer confusion reports.